`BetaClaudeCodeRBACGroupManagedSettings` is the object returned by the Set RBAC Group Claude Code Managed Settings endpoint of the beta Claude Code Managed Settings API, available to Claude Enterprise organizations. Its `type` is `claude_code_rbac_group_managed_settings`, and it includes `rbac_group_id`, `rbac_group_status`, `settings`, `created_at` and `updated_at`. An example `200` response:

```json
{
  "created_at": "2019-12-27T18:11:19.117Z",
  "rbac_group_id": "rbac_group_012rppKaSVsmTo6NqRDXQXNF",
  "rbac_group_status": {
    "type": "active"
  },
  "settings": {
    "foo": "bar"
  },
  "type": "claude_code_rbac_group_managed_settings",
  "updated_at": "2019-12-27T18:11:19.117Z"
}
```